**Change request: moving a Python agent's browser to another machine**

*Current state.* Our agent uses the beta browser toolset in Anthropic's Python SDK. The browser and the SDK process run on one host, and uploads are configured like this:

```python
from anthropic.tools.browser import BetaLocalFilePolicy

browser = MyBrowser(
    backend,
    configs={"file_upload": {"enabled": True}},
    confirm=make_confirm(),
    url_policy=url_policy,
    file_policy=BetaLocalFilePolicy(
        upload_roots=["/task/uploads"],
        download_dir="/task/downloads",
        expose_download_paths=False,
    ),
)
```

`MyBrowser` is our driver and implements `file_upload`, a member that is off unless enabled. `make_confirm()` builds our approval callable, which is mandatory once `file_upload` is on. `url_policy` is our check on `navigate` URLs. The one upload root holds only files for the current task.

*What protects us today.* For every upload, the SDK resolves the path, follows any symlinks, and rejects the call if the final location is outside `/task/uploads`. The policy also raises a configuration error when the download directory matches, contains, or falls inside an upload root. That second check may overlook a symlink, so we keep the two directories free of links to each other ourselves.

*Proposed change.* Run the browser on a separate remote host.

*Assessment.* The configuration above would not carry over. `BetaLocalFilePolicy`, like TypeScript's `BetaNodeFilePolicy`, inspects paths on the filesystem of the process running the SDK. A browser on another host doesn't share that filesystem and would receive no protection from it.

*Decision.* Approve only if the remote deployment adopts Anthropic's setup for remote and hosted browsers in place of the local file policy. Until then, keep the browser on the shared filesystem.